**PGA – Play Golf on Claude: it only looks up coaches, right? No booking?**

That's not right, because booking is part of what it does. The PGA – Play Golf app for Claude has three stated uses. You can compare the offerings of different golf coaches, you can view their availability, and you can book a lesson that fits your schedule. The app's tool names reflect this: get_golf_coach_availability and book_golf_lesson appear in its tool list next to the search tools. So the app covers checking when a coach is free and reserving the lesson, in addition to finding the coach.